**Running a trade study with no CAD tool**

A mechanical engineer who has no CAD backend still needs to be able to list design variants in a spreadsheet and hand them to the document-only `trade-study-report` skill. Such a hand-filled table has no document IDs, no regeneration status and no backend. For it to be valid input, the format has to be flat rather than a dump of CAD internals, all CAD-specific fields have to be optional, and the skill cannot demand values that only a CAD tool generates. The claude-for-manufacturing plugin writes these requirements into its variant manifest contract.